128 GB of memory and 16 CPUs, requested with `--max_memory '128.GB' --max_cpus 16`, is the suggested allowance for a whole-genome sequencing (WGS) run of nf-core Sarek that has exhausted its memory. When DeepVariant has trouble with the GPU, the choices are to confirm the NVIDIA Docker runtime is configured or to accept the slower CPU mode. Both pieces of Sarek advice are in the troubleshooting reference of Anthropic's nextflow-development skill, part of the bio-research plugin.